**Adding page retrieval only on turns that contain a URL**

An application might enable a fetching tool only when the user pastes a link and disable it on other turns. Under Claude API prompt caching, each such switch invalidates the cached system prompt and the cached messages. Both levels are hit whether the tool is being turned on or turned off. This is the caching behavior of web fetch, one of the Claude API's server tools.